# How to pull a month of per-user activity with the List User Activity endpoint

These steps produce one row per user for all of March 2026 from the Claude API's `GET /v1/organizations/analytics/users`.

**1. Confirm access.** The endpoint serves only organizations on a Claude Enterprise plan, and your API key needs the `read:analytics` scope.

**2. Send `starting_date` in place of `date`.** `date` selects a single UTC day, while `starting_date` opens a range and switches on rollup mode, which returns one row per entity aggregated over the whole range. Send only one of them. Both take UTC dates in YYYY-MM-DD format, no earlier than 2026-01-01, and `starting_date` is inclusive.

**3. Set `ending_date` to the day after the last day you want.** The end is exclusive, so March closes at April 1:

```
GET /v1/organizations/analytics/users?starting_date=2026-03-01&ending_date=2026-04-01
```

`ending_date` is valid only together with `starting_date`. It can be at most today and at most 366 days after `starting_date`. Leaving it out makes it default to today, a value that is resolved once when the first page is served and reused for the remaining pages.

**4. Interpret each field by its type.** Addable counters are summed across the days. A distinct count is never summed where that could double-count. Each field's description says which of four treatments it gets:

- recomputed exactly over the window,
- approximate, with typical error under 2%,
- null,
- a per-day sum, used for creation-event counts, which is exact because their per-day values cannot overlap.